A stamp collecting catalog is about to gain a third specialist agent, this one for auction results. Its author wants a simple rule for choosing the specialist's sites so that its web calls do not all fail on day one.

For multiagent sessions in Claude Managed Agents (beta, header `managed-agents-2026-04-01`), the rule is containment: keep each listed agent's `allowed_domains` inside the `allowed_domains` of the session's agent. A listed agent is one named in the `predefined_agents` list of `subagents`. If the combined lists have nothing in common, every `web_search` or `web_fetch` call returns `url_not_allowed`.

Subdomain matching helps here, because a listed domain covers its subdomains. With `example.com` on the session agent's list, this specialist list fits inside it:

```json
"allowed_domains": ["auctions.example.com"]
```

A specialist list holding only `example.net` would fall outside and leave no permitted domain.